The flight-planning code of a drone survey firm is kept on a Git server in the office, at a name like `git.survey.example`. That name points to a private address, and the firm's own operations engineer manages its DNS records. She has listed the name as an allowed host and wonders whether anything else is needed before agents can clone.

One more entry is required in self-hosted Claude Managed Agents. When an allowed hostname resolves to a private address and you control its DNS records, the name also goes into `git.private_hostnames` in the settings file. She writes `git.survey.example` there without a port and keeps the existing entry in `git.allowed_hostnames`, then applies the change.

This setting fits only because the DNS records are hers. Had someone else controlled them, she would use the host's IP address in `git.allowed_hostnames` and in repository URLs.